To forecast spending on Claude Sonnet 5.5 with batching and caching, a developer needs several rates: a 50% Batch API discount on input and output, $2.50 per million tokens for a 5-minute cache write, $4 for a 1-hour cache write and $0.10 for a cache read. That cache read price should not be carried over to other models, since it differs by model. Batch discounts and prompt caching rates are both part of the price list on Claude Platform's Pricing page, https://platform.claude.com/docs/en/about-claude/pricing.